The sibling roster is a system reminder that Claude Code gives a non-fork subagent at startup. It lists `main` and every other named agent in the session, and each entry is a valid `to` value for the `SendMessage` tool. It appears only when the subagent's tools include `SendMessage` and at least one other agent has a name, either because Claude named it when spawning it or because it runs as an agent team teammate. The roster is a snapshot, so agents named after the subagent starts aren't on it.